A text-adventure game tags each action from its narrator with a fixed label, and the engine ignores anything that isn't letter-for-letter equal. One tool pins the label to a single value:

```json
"action": { "type": "string", "const": "Open door" }
```

The developer already compares multiple-choice fields loosely but trusted this one, reasoning that a lone permitted value inside a `strict: true` tool can't vary. On Claude Haiku 5.5 it can. Structured outputs on Claude 5.5 and earlier models guarantees capitalization for neither string `enum` values nor string `const` values, and this holds for JSON outputs and strict tool use alike.

The change typically lands on the first letter of a word that follows a space, so `"Open Door"` might come back, with no error. The engine's case-insensitive comparison should cover this field too.